**If my overall number is flat, why would I bother breaking it down by user group?**

A flat total can conceal movement underneath. According to the metrics-review skill in Anthropic's product-management plugin, segment analysis, which looks at a metric separately for different user segments, often reveals that an aggregate metric masks important differences. The skill's example matches your case: a flat overall number might hide one segment growing while another shrinks. This is also why the skill's workflow asks whether segment breakdowns show an aggregate trend being driven by a specific cohort.